**Allowing a second email domain for Claude team members**

Some companies have staff on two email domains, while a Claude Team or Enterprise organization initially allows just the domain it was created with. An Owner can extend the list of allowed email domains when two conditions hold: the account has already been created, and the organization is not using domain capture.